**Can I just report the numbers from the runs where I picked my fastest Claude API configuration?**

No. A measured latency-optimization search on an eval closes with a final re-run, and the numbers from that fresh pass are the ones you report. Include each chosen result, up to two of the configurations tied with it, and the baseline, which is your current setup. A configuration here is one combination of model, effort and thinking. Run them in a fresh full pass, interleaved over the same tasks. If you set tasks aside earlier in the search, the final re-run uses those tasks. Its cost is held back when the plan is priced.